**Should `allowed_domains` entries start with `https://`?**

*New to Claude's web search tool. I copied URLs from my browser, and I want to limit results to one site's blog.*

Leave the scheme off. Entries in `allowed_domains` and `blocked_domains` are bare domains, optionally followed by a path. Write `example.com` for a domain, or `example.com/blog` when you want a path as well:

```json
{
  "type": "web_search_20250305",
  "name": "web_search",
  "allowed_domains": ["example.com/blog"]
}
```

The `allowed_domains` list includes results only from what it names, while `blocked_domains` keeps the named domains out of the results. One more rule often catches newcomers: a tool definition takes one of these lists, never both. A Messages API request that supplies the two together is rejected with a 400 error.